A tabletop game companion runs sessions that last for hours. Its developer estimates the remaining room in the conversation by counting the visible words, and with Claude reasoning before each move, the estimate keeps looking too generous.

The gap comes from thinking, the Claude API feature behind that reasoning. Thinking counts against the context window, the token space available to the conversation, and visible text understates it. The response's usage figures give the real numbers:

```json
{
  "usage": {
    "input_tokens": 64,
    "output_tokens": 505,
    "output_tokens_details": {
      "thinking_tokens": 163
    }
  }
}
```

Here 163 of the 505 output tokens went to thinking. Earlier thinking blocks that the model keeps count as input at their full length. Thinking block clearing removes blocks from earlier turns, with two costs: Claude loses that reasoning, and the prompt cache misses from the first cleared block.